Tomás runs a check whenever Claude tries to finish a turn, so that it keeps going until the test suite is green. His script exits 2 when tests fail, yet Claude still wraps up. The script also prints this on stdout:

```json
{"continue": false}
```

That line is the cause. In Claude Code, on events such as `Stop` and `SubagentStop`, a `continue: false` field in a hook's JSON output outranks exit code 2, and Claude or the subagent ends its turn. To keep Claude or the subagent working, Tomás should drop the field and let exit code 2 do the blocking, with the explanation on stderr.

`PreToolUse`, the event that fires before a tool call, behaves differently. There an exit-2 hook leaves the tool call blocked whether `continue: false` is present or absent.